An esports site produces match commentary as games unfold, using Claude Opus 5.5 with `speed: "fast"`. The developer tries Claude Opus 5.6 and finds that the quicker setting isn't offered for these requests, which now return an error. He needs to decide what to ship.

That setting is fast mode. For code migrating from Claude Opus 5.5 or Claude Opus 5, there are two routes wherever Claude Opus 5.6 lacks it:

1. Use Claude Opus 5.5 for the request.
2. Move the request to standard speed on Claude Opus 5.6, by removing `speed` and, if it is sent, the `fast-mode-2026-02-01` beta header.

He leaves live commentary as it is:

```json
{
  "model": "claude-opus-5-5",
  "max_tokens": 4096,
  "speed": "fast",
  "messages": [{ "role": "user", "content": "..." }]
}
```

The written recaps that appear the next morning go to `claude-opus-5-6` without `speed`.